**`ant beta:models list`**

`ant beta:models list` lists Claude models from the `ant` CLI and accepts `--beta`, the flag that sends a beta header. It is the command to use under API version `2026-10-21`, which the CLI first uses in version 2.0.0. The older form `ant models list --beta "$BETA"` no longer applies, since the `ant models` commands have lost that flag.

```bash
ant beta:models list --beta "$BETA"
```